**My SSH session in Claude Desktop's Code tab used to pick up an interrupted task by itself. Why is it waiting now?**

Claude Desktop v2.31226.0 (2026-10-08) changed SSH sessions to stop continuing an interrupted task on their own. To resume, you selected the session in the sidebar.

The release also made stops clearer. A stopped task showed a message with Try again, where before there was nothing to press. A task dropped because the host's sign-in expired while the app was closed now said so.

For third-party deployments, a later release added automatic recovery when Claude Code on the host is lost mid-task while the app is running: the app restarts it and continues the task.